**Q: My MCP Gateway logs keep saying "IP validation failed". What does that mean?**

The MCP Gateway in MCP Tunnels (private beta) validates the IP address of each upstream MCP server to help prevent server-side request forgery (SSRF). This message means the upstream resolved to an address outside `allowed_ips`, the CIDR ranges the gateway may connect to. See what the hostname resolves to, using your own server's name:

```shell
dig +short docs-mcp.internal
```

Only if that IP is legitimate should you update the gateway config to include the correct CIDR range. The setting has this shape:

```yaml
upstream:
  allowed_ips:
    - 10.0.0.0/8
```

Choose the smallest range that covers your MCP servers.